# Questions and answers: tools and status messages in Claude Sonnet 5 agents

**Does Claude Sonnet 5 call tools more than Claude Sonnet 4.6?**
Yes, by default. Claude Sonnet 5 is the more agentic of the two: it is quicker to pick up a tool and quicker to run loops that verify its own results.

**Which API setting raises tool use further?**
The effort parameter, which trades capability against speed and token cost, also affects tool calling. In agentic search and coding, Claude Sonnet 5 uses tools substantially more at `high` or `xhigh`. The default effort on Claude Sonnet 5 is `high`, so this matters most for applications that have lowered it.

**Can the prompt do the same job?**
Prompting is a second way to increase tool use. Tell Claude Sonnet 5 when each tool applies and how to use it properly. If web search tools sit idle, for instance, explain clearly why the model should search and how it should go about it. An illustrative instruction:

```text
Library versions change often, so search the web before recommending one. Search for the package name, read the release page, and report the version you found.
```

**The agent's messages between steps are too detailed for our users. What should we change?**
These messages are user-facing progress updates. When Claude Sonnet 5's updates have the wrong length or contents for a use case, write out in the prompt what a good update looks like and include examples:

```text
Keep progress updates to one sentence in plain language. Example: "Checked three release pages, now comparing versions."
```